**The four skills in the Monta plugin for Claude, compared**

The Monta plugin connects Claude to the Monta API for operating electric vehicle (EV) charging infrastructure. Alongside six commands (/charge-point, /charge-points, /charger-report, /charges, /diagnose and /help), it includes four skills. Each skill's description says what it does and when to use it.

| Skill | What it does | When it is meant to be used |
|---|---|---|
| monta-api | Holds core knowledge for working with the Monta API through the Monta MCP tools | Questions about Monta, EV charge points, chargers, charging sessions, sites, teams, wallets or price groups |
| monta-charger-troubleshooting | Finds out why a Monta charge point is failing by asking Monta AI | Questions about why a charger, charge point or charging station fails, won't charge, keeps stopping or delivers no energy |
| monta-charging-operations | Provides step-by-step workflows for EV charging operators using Monta | Tasks such as investigating a failed, stuck or zero-kWh charge, or checking why a charger is offline or in error |
| setup | Connects Claude to the Monta API and verifies the connection | Installing the plugin, running /monta:setup, asking how to get Monta API credentials, or finding Monta tools missing |

The broadest of the four is monta-api, which applies whenever one of its topics comes up, while setup concerns the connection itself. The two middle skills overlap in subject, because both deal with charging that goes wrong. Their descriptions differ in method: monta-charger-troubleshooting puts the question to Monta AI, and monta-charging-operations gives the operator a workflow to follow.